Bid packages for commercial construction jobs arrive as huge stacks of specifications, and an estimating tool trims them to fit Claude Haiku 4.5. Estimators complain that dropped appendices held the costly requirements, and that long scope summaries have to be requested in two parts.

Both complaints trace to limits that change with Claude Haiku 5.5, the current Haiku model. The context window, the number of tokens the model can work with at once, grows from 200K on Claude Haiku 4.5 to 1M on Claude Haiku 5.5. Max output on the synchronous Messages API doubles from 64K to 128K tokens.

The move also brings newer knowledge. The reliable knowledge cutoff, the date through which a model's knowledge is most extensive and reliable, is Feb 2025 for Claude Haiku 4.5 and Jun 2026 for Claude Haiku 5.5.